**Authenticating a usage query with AWS credentials**

An AWS access key ID, secret access key and session token replace the Bearer key when token usage is queried through Claude Platform on AWS. Three curl options carry out the SigV4 signing:

```bash
--aws-sigv4 "aws:amz:$AWS_REGION:aws-external-anthropic" \
--user "$AWS_ACCESS_KEY_ID:$AWS_SECRET_ACCESS_KEY" \
-H "x-amz-security-token: $AWS_SESSION_TOKEN"
```

The region appears both in the signing scope and in the host name. The signed GET request goes to `https://aws-external-anthropic.$AWS_REGION.api.aws/v1/organizations/analytics/usage`, the AWS address of the beta endpoint called Get Token Usage By Dimension.